**Q: My understanding is that if we deploy Claude commercially, Anthropic won't train the model on our data unless something is changed from the default. Is that correct?**

Yes, that matches what Anthropic states. On its Claude Platform page, under the heading "Your data stays yours," Anthropic says: "By default, Anthropic does not use customer data from commercial deployments to train Claude." Two qualifiers in that sentence set its scope. It describes the default behavior, and it applies to customer data from commercial deployments. The statement appears among the platform's controls and safeguards for data, next to Enterprise Frontier Safeguards and the residency option for choosing where data is stored and requests are processed.